"It isn't in this one, so let me check the other" is the search that Anthropic's estate-and-tax-brief skill, in the Claude for Financial Advisors plugin, forbids when two systems overlap. The advisor tells Claude where a household lives; Claude does not find out by searching. A match, multiple candidates, an empty result and an error Claude can't read all lead to the same next step, before any other call to either system. An example is "I couldn't find the Vasquez household in Wealthbox — is Redtail their book of record, or do they go by another name?" This is the book-of-record question.